Knowing that one Claude Platform feature is usable in a certain place says nothing definite about the next feature. Availability is recorded individually, on the page for each feature, and the same per-feature treatment applies to zero data retention (ZDR) eligibility and HIPAA readiness eligibility. The capabilities handled this way are the platform features, meaning those features of Claude Platform that work across its APIs.